**I like to know what a plugin brings along before I install it. I heard Claude Code's `/plugin` screens got better at this around 2.1.143 to 2.1.145. True?**

True, and it happened in three steps. Version 2.1.143 added projected context cost to the marketplace browse pane, shown as per-turn and per-invocation token estimates. Version 2.1.144 made the browse and discover panes show when a plugin was last updated. Version 2.1.145 then made the Discover and Browse screens list a plugin's components before installation: its commands, agents, skills, hooks, and MCP/LSP servers. After those releases you can check estimated token cost, recency and contents from `/plugin` without installing anything.